Memory store references and token counts for a dream, the Claude API's asynchronous memory-reorganizing job, can be read from the response to `POST /v1/dreams/{dream_id}/archive`. Entries like `{"memory_store_id": "...", "type": "memory_store"}` fill the arrays `inputs` and `outputs`. The counts `input_tokens`, `output_tokens`, `cache_creation_input_tokens` and `cache_read_input_tokens` sit under `usage`. An object such as `{"type": "create_new"}` is the value of `output_behavior`. All of these appear in the example `BetaDream` response of Archive a Dream, and they may change while the Dreams API is in research preview.